Proof Key for Code Exchange (PKCE) is part of each sign-in that uses signing in with Claude (beta). The sign-in runs on Claude Platform OAuth as an OpenID Connect (OIDC) authorization code flow with PKCE. Anthropic fills the role of OpenID provider. At the end of the flow, the developer's app holds a signed ID token with the account details that the user approved.